**`user_profile_id` and the headers of Update User Profile**

`user_profile_id` is the path parameter of the Claude API's beta Update User Profile endpoint, `POST /v1/user_profiles/{user_profile_id}`. It is a string that identifies which user profile to update, and it has the form `uprof_...`, as in `uprof_011CZkZCu8hGbp5mYRQgUmz9`. The endpoint lists three headers, all of them optional: `anthropic-version`, which is a string, `anthropic-beta`, which is an array of `AnthropicBeta` values, and `anthropic-workspace-id`, which is a string.